Devon runs operations at a medical billing company. It treats no patients, but it handles patient records on behalf of the clinics that hire it. He wants his staff to work on those records with Claude and wonders whether Anthropic's healthcare option is meant only for hospitals.

It isn't. The HIPAA-ready Claude Enterprise offering, available on Enterprise plans only, is designed for HIPAA-covered entities and their business associates. That includes healthcare providers such as hospitals, clinics, and physicians; health plans and insurers; healthcare data processors; business associates that handle protected health information (PHI) on behalf of covered entities; and other HIPAA-regulated entities.

One question settles the matter for an unsure organization: will it process PHI through Claude? Devon's company will, so it needs the HIPAA-ready offering with a Business Associate Agreement (BAA).